**Q: How is the Zoom plugin's `contact-center/` folder laid out?**

In the partner-built Zoom plugin of the anthropics/knowledge-work-plugins repository, the `contact-center/` skill folder has `SKILL.md` and `RUNBOOK.md` at the top. Shared Zoom Contact Center material sits in four folders:

- `concepts/` holds `architecture-and-lifecycle.md`.
- `scenarios/` holds `high-level-scenarios.md`.
- `references/` covers versioning and compatibility, samples validation, and environment variables, with standardized `.env` keys and where to find each value.
- `troubleshooting/` holds `common-drift-and-breaks.md`.

Three platform subfolders, `android/`, `ios/` and `web/`, each contain their own `SKILL.md`, lifecycle concepts, examples, a reference map and `troubleshooting/common-issues.md`. The web subfolder, for instance, includes `concepts/lifecycle-and-events.md`, `examples/app-context-and-state.md` and `references/web-reference-map.md`.